`models[]=claude-opus-5-6` shows the query-string form of a list filter in Claude's Usage and Cost Analytics API (beta): the filter name, square brackets, and one value. More values mean repeating the filter, once for each. Model names deserve a second look, because a misspelled one returns no error and simply matches nothing.

```text
GET /v1/organizations/analytics/cost?starting_at=2026-09-01T00:00:00Z&ending_at=2026-10-01T00:00:00Z&models[]=claude-opus-5-6&models[]=claude-sonnet-5
```